**Q: We collect OpenTelemetry events from Claude Code. Can I put something in the status line that lets me match what's on screen to those events?**

Use `prompt_id`. In the JSON session data that Claude Code passes to a status line script, it is a UUID identifying the user prompt currently being processed, and it matches the `prompt.id` attribute on OpenTelemetry events:

```json
{
  "prompt_id": "550e8400-e29b-41d4-a716-446655440000"
}
```

Print that value in the status line, then look for the same UUID in the `prompt.id` attribute of your events. The field is absent until the first user input, so a freshly started session has nothing to show, and your script should allow for that.